**Q: If an event is unexpected, is that alone enough to make it an "unanticipated problem" under the definition in the clinical-trial-protocol skill's template?**

No. The example text in 8.4.1 of `FDA-Clinical-Protocol-Template.md`, from Anthropic's anthropics/healthcare repository, attributes its definition to the Office for Human Research Protections (OHRP). OHRP considers unanticipated problems involving risks to participants or others to include, in general, any incident, experience or outcome that meets all three criteria. The event must be unexpected. It must also be related or possibly related to participation in the research. And it must suggest that the research places participants or others at a greater risk of harm than was previously known or recognized.